# Questions and answers: tokens and their validators in the Claude Office add-in

These answers cover the customer-owned Entra (Azure AD) app described by the claude-for-msft-365-install plugin in anthropics/financial-services.

**Which manifest keys call for my own app?**
Any of four keys does. `graph_client_id` puts Outlook's Graph consent on your app, `entra_scope` needs an access token audienced to your API resource, and `gateway_auth_source=entra` has your gateway or a Foundry resource validate a token audienced to it. The fourth is a `graph_cloud` other than `global`, as Anthropic's app exists only in the commercial cloud.

**What does my own backend check?**
With `entra_scope` or `gateway_auth_source=entra`, the access token arrives as `Authorization: Bearer`. In the commercial cloud the issuer `iss` should be `https://login.microsoftonline.com/<tenant-id>/v2.0`, the audience `aud` should be your Application ID URI (`api://<app-guid>`), and `scp` should list the scopes you exposed, separated by spaces. The signing keys (JWKS) come from `https://login.microsoftonline.com/<tenant-id>/discovery/v2.0/keys`.

**Who validates the token in keyless direct Foundry access?**
Azure does, since that path has no backend of yours. It verifies the signature and the audience `https://cognitiveservices.azure.com`, and the user's Cognitive Services User role on the resource decides whether the call is authorized. The `scp` value is `user_impersonation`.

**Does `user_impersonation` imply an on-behalf-of exchange?**
It does not. The permission is delegated and belongs to the add-in's interactive sign-in for each user. Azure AI resources do not support a server-side on-behalf-of exchange.

**Which permissions does Bedrock need?**
Bedrock workload identity federation, configured with `aws_role_arn`, needs no API permissions on the Entra app. The ID token alone is the web identity.